The roster of a coordinator in Claude Managed Agents (beta) is the set of agents it may delegate to, and it takes up to 20 entries. The `self` entry, which stands for the coordinator itself, may be among them once at most. This `multiagent` argument for `client.beta.agents.create()` in the Python SDK uses three entries, where `reviewer` and `test_writer` are agents created earlier:

```python
multiagent={
    "type": "multiagent_20261001",
    "subagents": {
        "type": "enabled",
        "predefined_agents": [reviewer.id, test_writer.id, {"type": "self"}],
    },
}
```